**My turn timed out on the server. Is that work lost?**

*I had the idea that a timeout meant starting over, even with Resumable Messages enabled on the Claude API.*

Not necessarily. With Resumable Messages (beta, header `resumption-2026-10-08`), the server timeout is one of three stops at which the API can pause the turn and return a resumption token. The other two are reaching `max_tokens` and stopping with `pause_turn`. In any of these cases, your client can send the complete blocks back along with the token, and Claude continues from where it stopped. Note the word "can": a token isn't promised. The feature is meant for long responses, so check whether a token came back before you try to resume.